**Mod drawings missing in the Desktop app or VS Code**

"A drawing works in the terminal and not in the Desktop app or VS Code" is a known symptom for Claude Code mods, the plugins whose hooks add commands, drawings, or behavior changes. It has two explanations. The app may not draw the render site (the place in the interface the mod draws into) or an element the mod uses. Alternatively, the session may be one in which the VS Code extension draws nothing for mods. In both cases only the drawing is affected, and the mod's other hooks still run.